In the database of an energy-usage advice product, each utility has an `approved` column that is set once at onboarding and never read from Anthropic again. The developer wonders whether that is enough, and what to do when a utility wants to leave the arrangement.

It isn't enough for a customer who applied to Anthropic for Enterprise Frontier Safeguards (EFS). On Claude Platform, the platform may use EFS for that customer only while three features on the user profile stay `active`: `storage`, `cmek` and `human_review_exemption`. The checks that began during onboarding therefore continue afterward, by retrieving the user profile with `GET /v1/user_profiles/{id}` and reading those three statuses. To end EFS for a utility, the platform moves that utility's traffic.